A backend developer counts four endpoints in a meeting room API and assumes his MCP server owes Claude four tools. Staff, though, ask for only two things: finding an available room and booking it.

Claude Academy's course on building an MCP server works through this case with a fictional room booking API and groups the endpoints by task, which leaves two tools:

| Endpoint | What it does | Tool |
|---|---|---|
| `GET /rooms` | Lists rooms | `find_available_rooms` |
| `GET /bookings?day=` | Lists a day's bookings | `find_available_rooms` |
| `POST /bookings` | Adds a booking | `book_room` |
| `DELETE /bookings/{id}` | Cancels a booking | None |

The cancel endpoint gets no tool because neither finding nor booking needs it. Since the API is made up, these tools can't be run, but the developer can map his own endpoints to tasks the same way.